`field_sources` is a required field in the customer-inquiry-intake skill of the Claude for Manufacturing plugin, and the consumer of the extraction blocks on it. It reflects the skill's provenance rule: every field extracted from a request for quotation (RFQ) carries which file and which page it came from, so the estimator can verify it without re-reading the package. The skill's stated reason is that an estimator who cannot trace a number will re-derive all of them, and then nobody has been saved any work.